A developer who wants to see what a reviewer said about an MCP connector, change the listing, or look at how a live connector is doing can do each of these for a Claude directory listing. Edits have consequences: changing an approved listing before publishing returns it to draft for another review, while a published listing stays live until a submitted edit is approved. Feedback, edits, and metrics together are covered in Anthropic's guide named "Manage your directory listing".